**Emem plugin: I have to upload my files to use them with it, correct?**

No, not according to its listing in the Claude marketplace. Emem says that files can stay on your machine, with only their tokens sent. The word is "can", so the listing presents keeping files local as an available option.

The same listing says that notes, files and observations are kept private to your account. That account is the one you sign in to when you connect Emem, which describes itself as signed-in memory for AI agents. Separately, the listing says you can share sources with your organisation and partners. These privacy statements are the listing's claims about the plugin.